**Where is a team's Claude spend concentrated?**

To learn where a team's spending on Claude piles up, an admin on a Claude Enterprise plan can open a smart report, which covers the work a team gets done with Claude and its list-price cost. The list showing where spend concentrates appears under the title "Most expensive sessions." These reports are meant for planning your investment in Claude, not for judging individual performance or making employment decisions.